**Q: Once a `clear_at` system message has expired, Claude no longer sees it, so I can safely prune it from my array to save tokens. Correct?**

No on both counts: pruning saves nothing and it isn't safe. Under the Claude API beta `mid-conversation-system-clear-at-2026-08-21`, a `role: "system"` message with `clear_at: "next_user_message"` renders for one turn and then remains in the transcript in a cleared state. In that state it costs no input tokens, so there's nothing to reclaim. It is still part of the prefix, though, and removing it edits the history, which makes the prompt cache miss from that point.

Treat the array as append-only: add a fresh reminder when you need one and resend the cleared copies exactly where they were.